"Part 1, Part 2, Part 3" is all that the top of a parcel-locker company's API notes says. The developer added that list so Claude could find its way around a long file, yet the entries reveal nothing about where batch calls or deletions are explained.

The notes are a reference file in an Agent Skill, a folder of instructions that Claude opens as needed starting from `SKILL.md`. Reference files over 100 lines should begin with a table of contents, and Anthropic's sample for an API reference names each topic and annotates some entries with what they cover:

```markdown
# API Reference

## Contents
- Authentication and setup
- Core methods (create, read, update, delete)
- Advanced features (batch operations, webhooks)
- Error handling patterns
- Code examples
```

A list like this shows Claude the file's full scope even during a partial preview, so it can continue to the complete file or a particular section.